Whether a program conforms to its protocol as a whole is a wider question than whether it handles a message too soon. Only the narrower one, the moment input is processed set against the moment it is permitted, is asked in stage 2 of the Claude Security plugin's attack-surface-analysis pipeline. That limit to reachability ordering, with no broader compliance claims, is part of the stated scope of the Early Reachability Audit.